Twenty installation settings come back per page by default when a Claude Enterprise organization lists them through the Plugins API, and a caller can ask for as few as 1 or as many as 100 with `limit`. Each response from `GET /v1/organizations/plugins/{plugin_id}/installation_settings` includes a field holding a token string or null:

```json
"next_page": "page_MjAyNi0wOS0xNlQxNDowNTowOVo"
```

To fetch the following page from List Plugin Installation Settings, the client sends that token in the `page` query parameter, which accepts up to a length of 2048.